A teaching assistant building a homework-feedback tool has twenty sample answers saved in a CSV file, a few more in her head, and a sense that she needs still more variety. The Evaluate feature in the Anthropic Console, announced July 9, 2024, accepts test cases (the inputs a prompt is tried against) in three ways. She can add them manually, import them from a CSV, or ask Claude to auto-generate them with the "Generate Test Case" feature. Any of them can be modified as needed, so she can edit a generated answer that doesn't fit her course. When the set looks right, she runs all of the test cases in one click rather than submitting each one separately.